**Who in our company is actually in charge of Claude Code artifacts?**

*We just moved to a Team plan, and people are publishing these live web pages from their Claude Code sessions. Is that something each developer manages, or is there a central place?*

There is a central place. Artifacts are the interactive pages that Claude Code publishes from a session to a URL on claude.ai, and on Team and Enterprise plans an Owner controls them for the organization from the claude.ai admin settings at `claude.ai/admin-settings/artifacts`. They are on by default on those two plans, unless the organization uses customer-managed encryption keys (CMEK). Admin management doesn't apply to Pro, Max, and Ultra plans, where an artifact is private to its author until the author shares it.